**Three implementation patterns for Zoom Meeting SDK listeners on Windows**

The Virtual Method Implementation Guide, a Windows Meeting SDK reference in the partner-built Zoom plugin of the `anthropics/knowledge-work-plugins` repository, describes three patterns for writing the C++ listener callbacks that the Zoom SDK requires. A minimal implementation is an empty stub, used when the method's functionality is not needed. A logging implementation prints a message when the callback fires and is the pattern the guide recommends for debugging. A full implementation, meant for important callbacks, contains real handling logic, as in its `onMeetingStatusChanged` example.